Hoping to save tokens, a site reliability engineer plans to have a recurring status check run once an hour, while still expecting updates every ten minutes during a serious outage.

That combination fails with the On-Call Kit's weather report routine (anthropics/oncall-kit, `templates/routines.md`). The schedule interval should be the tightest cadence the team ever wants, because the cadence guard inside the weather skill only decides whether a firing does anything. The schedule must never be set slower than the fastest target gap, or a page-severity incident cannot get its tight cadence. With the template's placeholder gaps of 10 minutes during a page-severity incident and 60 minutes when quiet, the schedule should fire at least every 10 minutes. The savings come from the guard, since most firings exit after two reads.